System requirements for Claude for Foundation Models, a beta Swift package that serves Claude through Apple's Foundation Models framework, cover the toolchain and the operating system. The toolchain is Xcode 27 (beta). The operating system is one of iOS 27, macOS 27, visionOS 27, or watchOS 27, each also in beta. Those are the releases in which the Foundation Models framework supports server-side language models.